A `cache_control` breakpoint on a timestamped block turns Claude prompt caching into writes with no reads. Take static system context in blocks 1 through 5 and a block 6 holding a timestamp and the user message, with the breakpoint on block 6. The first request writes a hash that includes the timestamp. The second has a new timestamp and thus a different hash, and the lookback through blocks 5, 4, 3, 2 and 1 finds nothing, since no entry was ever written at those positions. Every request is billed for a fresh cache write.